**A proxy in the local configuration file has no effect**

If Claude Desktop on 3P (1.44121.1 or later) disregards a proxy pinned in a local configuration file, look at the device's MDM profile or registry policy. A managed policy that contains just one of the two proxy keys causes both to be skipped in the local file. Certain unrelated profile keys trigger the same result, `disableAutoUpdates` among them. The local keys affected are `egressProxyUrl`, which names a proxy, and `egressProxyPacUrl`, which names a proxy auto-configuration script.